**Worker versions that run on the work secret alone**

The `ant` CLI and the Python, TypeScript, and Go SDKs can each act as the worker inside a self-hosted Claude Managed Agents (beta) sandbox. To authenticate with only the work item's secret, the per-session credential from Anthropic, and no environment key, the worker needs one of these versions or later:

| Worker | Minimum version |
| --- | --- |
| `ant` CLI | 1.32.0 |
| `ant` CLI with memory stores | 1.33.0 |
| Python SDK | 1.5.0 |
| TypeScript SDK | 0.125.0 |
| Go SDK | 1.72.0 |